Suppose you are iterating on code on your own machine and want Claude Code to interrupt less often, but you don't want the classifier model that auto mode uses to review actions. On macOS, Linux, or WSL2, the built-in Bash sandbox covers this case. Open the session with `claude --permission-mode default`, enter `/sandbox`, and choose auto-allow. You are now in Manual mode with the sandbox's auto-allow mode on. Expect certain commands to keep asking for approval.